# How to export every chat in a Claude Enterprise organization

This procedure uses cURL and the Compliance API, whose chat endpoints are limited to Claude Enterprise organizations. It needs a Compliance Access Key with the `read:compliance_user_data` scope. No list of users is required.

**1. List chat metadata.** Call List chats without `user_ids[]`, so that the query includes every chat that the key covers, and sort by last update time. This pairing is the recommended export method, because a single paginated loop catches new chats, chats with new messages, and chats deleted in claude.ai across all users.

```bash
curl --fail-with-body -sS -G \
  "https://api.anthropic.com/v1/compliance/apps/chats" \
  -H "x-api-key: $ANTHROPIC_COMPLIANCE_ACCESS_KEY" \
  -H "anthropic-version: 2026-10-21" \
  --data-urlencode "order_by=updated_at" \
  --data-urlencode "updated_at.gte=2025-06-01T00:00:00Z" \
  --data-urlencode "limit=100"
```

The `updated_at.gte` bound restricts results to chats updated on or after June 1, 2025.

**2. Page forward.** Results arrive oldest first by the `order_by` field, and `id` breaks ties. The response carries `first_id`, `last_id`, and `has_more`. While `has_more` is true, send `last_id` back as `after_id` to move toward newer chats.

**3. Fetch content.** The list holds metadata only, such as `id`, `name`, timestamps, `model`, and `user`. Request each chat's messages to get its content, attached files, and inline artifacts, which are structured documents that Claude generates inside a chat.

```bash
curl --fail-with-body -sS \
  "https://api.anthropic.com/v1/compliance/apps/chats/claude_chat_01H5CWunD7RpVJ5bHa8RCkja/messages" \
  -H "x-api-key: $ANTHROPIC_COMPLIANCE_ACCESS_KEY" \
  -H "anthropic-version: 2026-10-21"
```

**4. Save your position.** Store the `last_id` of the final page. The next run starts by passing that value as `after_id`.